**`ant` system requirements**

`ant`, the official CLI for the Claude Platform, runs on macOS, Linux or Windows. It brings the Claude API to the terminal for sending messages, managing agents and sessions, uploading files and scripting against every API endpoint. It can be installed with Homebrew, or with Go version 1.22 or later:

```sh
brew install anthropics/tap/ant
```

```sh
go install 'github.com/anthropics/anthropic-cli/v2/cmd/ant@latest'
```